Two founders have built a Claude plugin for their scheduling tool, and it has sat unpublished for a week. One of them has been searching for a business development contact, convinced they need some official relationship with Anthropic before they can be listed. The other expects the listing to appear the moment they submit.

Both assumptions are wrong. Anthropic's directory at claude.ai/directory, the catalog inside Claude where people find and add plugins and connectors, has no partner program that a developer must apply to first. The founders can go straight to submitting the plugin once it's ready.

Submission does not equal listing, though. Anthropic checks every submission before it shows up in the directory, so their launch plan should treat that review as a step between submitting and being available to add.